**Q: I run messaging for a few different brands, and each has its own Attentive account. Can I move between them when I'm working through Claude, or am I stuck with one?**

You can move between them. According to its listing in the Claude marketplace, the Attentive MCP server, which connects Attentive to Claude and other AI assistants, lets people who manage more than one account switch among their Attentive accounts. The condition is access: the accounts you can switch between are the ones you have access to. Keep in mind that the listing also ties available channels and features to the Attentive account and its enabled capabilities, so what you can do after switching depends on the account you have moved to.